A hand-maintained spreadsheet tells a coworking space's member chatbot which Claude models may go online. Whenever the operations team tries a different model, someone forgets to update the sheet, and the bot either hides a working feature or sends a request that the model can't accept.

The Models API holds this answer. To learn whether a model accepts the web search tool, read this value for that model before sending the request:

```
capabilities.server_tools.web_search.supported
```

The chatbot can read it when a model is selected and attach the tool to its Messages API request only when the model supports web search, for example with `{"type": "web_search_20250305", "name": "web_search"}` in `tools`. One condition is separate from this check: on `web_search_20260209` and later, models without programmatic tool calling support also require `allowed_callers: ["direct"]`.